Four tracing decisions can differ from one Anthropic Python SDK client to the next: whether it emits OpenTelemetry spans at all, which tracer provider it uses, whether it records content, and which conversation ID it carries. A single constructor option, `open_telemetry`, answers all four. Give it `False` for no spans. Otherwise give it a dict, using `tracer_provider` for the provider, `content_mode` nested under `traces` for content, and `conversation_id` for the ID.

```python
# provider is an OpenTelemetry TracerProvider
Anthropic(open_telemetry={"tracer_provider": provider, "traces": {"content_mode": "content"}})

Anthropic(open_telemetry=False)
```